One line of output per raw event, each showing the event's type, is all it takes to watch a Claude API stream go by. In the Anthropic Python SDK this needs no `with` block and no helper. The request names a model such as `claude-opus-5-6`, sets `max_tokens=64000`, supplies a user message, and is iterated in place. The argument that makes the call iterable as raw events, without any final-message accumulation, is `stream=True` on `client.messages.create()`.

```python
for event in client.messages.create(model="claude-opus-5-6", max_tokens=64000, messages=[{"role": "user", "content": "Write a story"}], stream=True):
    print(event.type)
```